Four requirements attach to a trial witness statement in England & Wales for the Business & Property Courts (or any CPR-governed proceeding), according to a Claude skill for litigators. The words have to be the witness's own, and argument is not allowed. Any documents that refreshed the witness's memory have to be identified. Both the confirmation of compliance and the legal representative's certificate have to be included. The rule behind these is PD 57AC, as summarized by `brief-section-drafter` in the litigation-legal plugin of Anthropic's claude-for-legal repository.